Before starting a raw recording with the Zoom Windows Meeting SDK, an app should make sure the `IMeetingRecordingController` exists and that the feature can be used, says the guide in the partner-built Zoom plugin from Anthropic's knowledge-work-plugins repository. Once the pointer is known to be non-null, the app asks the controller and proceeds only on success:

```cpp
if (recordingCtrl->CanStartRawRecording() == SDKERR_SUCCESS) {
    recordingCtrl->StartRawRecording();
}
```

This two-stage test, pointer first and feature second, is the pattern the guide titles "Check Availability Before Use".